**Planning brief: availability, retention, and ownership**

An engineering lead evaluating self-hosted sandboxes for Claude Managed Agents needs three sets of facts before assigning work.

**Availability**

| Platform | Status | Note |
|---|---|---|
| Claude API | Beta | |
| Claude Platform on AWS | Beta | |
| Claude Models on Google Cloud (Anthropic managed) | Beta | You write your own worker, which calls the Environments Work endpoints |

The beta header for Managed Agents is `managed-agents-2026-04-01`. The worker is the process on your side that picks up work for sessions, so a Google Cloud plan should include time to build it.

**Retention**

Sessions are stateful resources, which means a transcript stays until you delete it. Zero Data Retention (ZDR) does not apply to Managed Agents, apart from self-hosted Managed Agents under Legacy ZDR.

**Ownership**

Security is split. Whatever the environment, Anthropic protects the pieces it operates: the integrity of sessions and the work queue, isolation between tenants, and agent-context minimization. Self-hosting places the rest with your team:

- the sandbox image and runtime
- network egress
- credentials
- isolation of untrusted workloads
- tool permissions
- log retention
- local copies of memory stores

Network egress often needs an owner outside the application team, since the sandbox's reach is set by your VPC and firewall rules. Leaving outbound traffic open lets a compromised tool execution contact any external host. Ask the people building the tools for a list of required endpoints, and permit only those.